Turning an observed market trend into product strategy takes six answers: a clear description of the change, its driver (technology, regulation, behavior or economics), the segments or categories it touches, its timing (happening now, 1-2 years out, or 3-5 years out), its meaning for your own strategy, and the way competitors are responding. Anthropic's product-management plugin packages these as the Trend Analysis Framework inside its competitive-brief skill.